For brand voice work with an AI agent, the Claude marketplace on claude.com lists a plugin made up of 12 independent AI agent skills. The areas those skills address are consistency review, localization, product microcopy, terminology, on-brand copy, messaging, voice and tone guides, and brand tone strategy. This set of 12 skills is listed under the name Brand Tone Skills - Automations.app.